**Giving agents web access on `bedrock` or a gateway in another format**

A custom tool or an MCP server is how you reach the web from self-hosted Claude Managed Agents when the built-in web tools aren't supported, as on `bedrock` or on a model gateway whose format isn't `anthropic-messages`. Don't wait for an error to signal the need, because none is raised: the agent's definition keeps showing the tool while the agent runs without it. This quiet omission applies to both `web_search` and `web_fetch`.